**What can an entry in Claude Code's `allowedMcpServers` look like? Can one entry hold both a name and a command?**

One entry can't hold both. The setting, which allowlists the MCP servers users can add, is an array of objects, and each object has exactly one of three keys:

- `serverName` takes a string made only of letters, numbers, hyphens and underscores.
- `serverCommand` takes an array holding the command and its arguments, which Claude Code matches exactly.
- `serverUrl` takes a URL pattern that can use `*` wildcards.

Here are two separate entries, one by name and one by command:

```json
{ "serverName": "github" }
```

```json
{ "serverCommand": ["npx", "-y", "@modelcontextprotocol/server-filesystem"] }
```

Mixing types has a consequence: with any `serverCommand` entry present, stdio servers must match a `serverCommand` entry.